**Inherited a tunnel from a colleague who left. Its page in claude.ai has no Beta badge that I can see, so it can't be one of the old preview ones, right?**

The badge is only one of three signs, so check the others before deciding. A research preview MCP tunnel's page in claude.ai shows a **Beta** badge, or shows **Beta token**, or has no **Connect tokens** section. Any one of these marks it as a research preview tunnel.

Open the tunnel's page again and look for the words **Beta token** and for a **Connect tokens** section. If you find the first or can't find the second, read the guidance on upgrading from research preview before you deploy any change to that tunnel in Claude Enterprise.